**Testing pod credentials without the application**

A warehouse inventory assistant on EKS can't reach the Claude API, and its developer can't tell whether the fault lies in her code or in the identity setup. She wants a test that bypasses the app.

Workload Identity Federation trades a pod's projected service-account token for an Anthropic access token, and she can run that exchange by hand. From a shell inside the pod, she reads the token file and posts the JWT to the token endpoint:

```bash
JWT=$(cat "$ANTHROPIC_IDENTITY_TOKEN_FILE")

curl -sS https://api.anthropic.com/v1/oauth/token \
  -H "content-type: application/json" \
  -d @- <<JSON
{
  "grant_type": "urn:ietf:params:oauth:grant-type:jwt-bearer",
  "assertion": "$JWT",
  "federation_rule_id": "$ANTHROPIC_FEDERATION_RULE_ID",
  "organization_id": "$ANTHROPIC_ORGANIZATION_ID",
  "service_account_id": "$ANTHROPIC_SERVICE_ACCOUNT_ID",
  "workspace_id": "$ANTHROPIC_WORKSPACE_ID"
}
JSON
```

The token goes in `assertion`, and the four ID fields identify the federation rule, organization, service account and workspace. A working setup answers with an `access_token` and an `expires_in` value.